A Docker Compose install of the Claude Enterprise MCP tunnel stack, using a setup token or your own CA, renews its server certificate on the first host only, following the daily schedule from setup. Each new certificate has to be copied to any hosts you added. On every host, run this from the install's deployment directory to read the expiry date:

```bash
sudo openssl x509 -in data/tls.crt -noout -enddate
```